**Q: New to this. How do I hook my server up to Claude Science using SSH?**

Use the Claude desktop app, version 18.57950 or later.

1. Open **Science** in the sidebar and select **Add compute** under **Remote compute**.
2. If **Connect over SSH instead** appears, select it.
3. Choose your machine from the list, or add it with **Add SSH connection**.
4. Select **Connect**. Alternatively, select **Start new chat** and send the message.
5. Select **Allow** when Claude asks.

From then on, Claude can also use that machine in your other chats in the app. SSH works with Linux machines and Apple silicon Macs. Be aware that Claude's shell commands over SSH run as you with no sandbox, so they can change or delete files.